Ahmed plays a chime when Claude Code is done with a request. One afternoon he waits in silence for twenty minutes, then discovers that the turn had ended long ago with an API error.

His chime is a hook, a user-defined command that Claude Code runs automatically on a lifecycle event, and he attached it to only one of three events that mark the end of a turn. `Stop` fires when Claude finishes responding. `StopFailure` fires when the turn ends due to an API error. `Interrupt` fires when an interrupt ends the main conversation's turn.

To hear about errors, Ahmed registers a second handler on `StopFailure`, perhaps with a different sound so he can tell the outcomes apart. If he also wants a signal or a log entry when a turn is cut short by an interrupt, he adds a handler on `Interrupt`.